Amara operates the monitoring stack at a shipping company. She wants data from Claude Desktop sent to her own collector, and the network team has asked which background traffic can be switched off to keep their traffic logs short.

The baseline managed configuration of Claude Desktop, listed under v1.3036.0 (2026-04-16), had keys for both jobs. For export over OpenTelemetry, it included `otlpEndpoint` (a string, the collector endpoint), `otlpProtocol` (an enum, the exporter protocol) and `otlpHeaders` (an object, the exporter headers).

For blocking, it included three separate booleans. `disableEssentialTelemetry` blocks essential telemetry, `disableNonessentialTelemetry` blocks nonessential telemetry, and `disableNonessentialServices` blocks nonessential services.

All six are MDM key names, deployed through a plist or the registry. Amara enters her collector's address in `otlpEndpoint`, adds its headers in `otlpHeaders`, and sets to `true` each blocking key that the network team picks.